To keep Claude going in Claude Code until everything you asked for is done, have a Claude model check for unfinished work and describe what remains. That description travels in the `reason` field of an `"ok": false` decision, and Claude gets it and continues, unless the decision also marks the condition `"impossible": true`. The mechanism is a prompt-based hook attached to the `Stop` event in a settings file:

```json
{"hooks": {"Stop": [{"hooks": [{"type": "prompt", "prompt": "Check if all tasks are complete. If not, respond with {\"ok\": false, \"reason\": \"what remains to be done\"}."}]}]}}
```